Before any Word document is produced, the numbers in a company tear sheet are checked for internal consistency by the S&P Global plugin's tear-sheet skill. The checks cover margins, growth rates, whether segments sum to total revenue, whether percentage columns add to about 100%, and valuation cross-checks such as EV divided by revenue matching the stated multiple. All of them run in the same pass that computes derived metrics, which the skill in anthropics/financial-services names Step 3b (Calculate Derived Metrics).